Sending a message to a Claude Managed Agents session and connecting to its stream afterward leaves a gap, since whatever occurred before the connection opened is not delivered on that stream. Reversing the order closes the gap. A Ruby application calls `client.beta.sessions.events.stream_events` with the session ID, posts its `user.message` event with `send_`, and then iterates over the stream. This ordering is called stream-first.

```ruby
stream = client.beta.sessions.events.stream_events(session.id) # step 1
client.beta.sessions.events.send_(                             # step 2
  session.id,
  events: [{type: "user.message", content: [{type: "text", text: "Review the auth module"}]}]
)
stream.each { |event| puts event.type }                        # step 3
```